Compaction in the background rests on a property of on-demand compaction (Claude API beta, `compact-2026-09-04`): turns taken after the compaction request went out fall outside the summary. They go after the `compaction` block as they are, and the API hands every message following the block to Claude without changes. If a reply arrived during summarization, `messages` starts with two `assistant` entries, which is fine since the block leads.

```json
"messages": [
  { "role": "assistant", "content": [{ "type": "compaction", "content": "Summary of the conversation: ...", "signature": "EuYBCkQY..." }] },
  { "role": "assistant", "content": "For Recipe, use title, description, servings, prep_minutes, and cook_minutes." },
  { "role": "user", "content": "Now do the same for Ingredient." }
]
```